**Q: What does `bypassPermissions` actually switch off in Claude Code, and is it OK to use on my laptop?**

The `bypassPermissions` mode disables most permission prompts and safety checks, so tool calls execute immediately. That includes writes to protected paths, the small set of paths that hold repository state and Claude's own configuration.

Running it directly on your laptop isn't what it's for. Use this mode only in isolated environments such as containers, VMs, or dev containers without internet access, where Claude Code cannot damage your host system. A few exceptions still end in a prompt or a denial by default, but most calls go ahead with no check.